What makes an encrypted object disappear from a customer's Google Cloud Storage bucket? Its age does: after an object holding Anthropic-encrypted prompts, responses, and model reasoning is 28 days old, it gets deleted, and it's permanently removed at least a day later. The work is done by lifecycle rules that belong to the bucket itself. The objects are Sealed Safety Data, kept in customer-owned storage under Anthropic's Enterprise Frontier Safeguards beta.